**`IAsyncEnumerable` as the streaming return type**

`IAsyncEnumerable` is what streaming methods return in the Anthropic C# SDK, and `await foreach` is the statement that consumes it. For messages, the Claude API stream comes from `client.Messages.CreateStreaming`, which accepts a `MessageCreateParams` just as `client.Messages.Create` does:

```csharp
using System;
using Anthropic;
using Anthropic.Models.Messages;

AnthropicClient client = new();

MessageCreateParams parameters = new()
{
    MaxTokens = 1024,
    Messages = [new UserMessageParam { Content = "Hello, Claude" }],
    Model = Model.ClaudeOpus5_6,
};

await foreach (var message in client.Messages.CreateStreaming(parameters))
{
    Console.WriteLine(message);
}
```